Priya has just joined a small team building a Zoom integration, and she needs to set up the configuration file that holds the app's sign-in settings. She wants to know which names to put in it before she starts copying values.

The Zoom plugin, in the partner-built directory of Anthropic's knowledge-work-plugins GitHub repository, has an OAuth skill with a reference that lists four standard `.env` keys for Zoom OAuth:

```
ZOOM_CLIENT_ID=
ZOOM_CLIENT_SECRET=
ZOOM_REDIRECT_URI=
ZOOM_ACCOUNT_ID=
```

`ZOOM_CLIENT_ID` and `ZOOM_CLIENT_SECRET` are required. `ZOOM_REDIRECT_URI` is required for user-level OAuth, and `ZOOM_ACCOUNT_ID` is required for Server-to-Server (S2S) OAuth. Priya can start her `.env` file from these four names and fill in the ones her type of OAuth app calls for, taking each value from Zoom Marketplace.